# Questions and answers: stale checks and the Open inquiries block

These answers concern the intake form contract (version 7) of Anthropic's claude-for-manufacturing plugin, the form that `customer-inquiry-intake` emits from a request for quote (RFQ) and `quote-build` consumes.

**Where are open inquiries listed?**
Each has a single pipe-separated line in the `## Open inquiries` block of the private Open work page:

```
- EH-RFQ-0912 | Example Hydraulics | file: inquiries/example-hydraulics-EH-RFQ-0912.intake.txt | paused_at_step: 5 | waiting_on: customer answers to Q1-Q3 | stale_after: 2026-11-17 | bid_decision_state: draft
```

The seven items always run from reference and customer through the file, `paused_at_step`, `waiting_on` and the ISO-dated `stale_after` to `bid_decision_state`.

**Why does the line include `bid_decision_state`?**
It is there so that a stale check never resurfaces a declined inquiry. Every stale check passes over an inquiry marked `declined`, since a decision is never made stale. Presenting it as waiting on the customer would put work already decided back in the unbid book.

**Is "stale" a kind of bid decision?**
No, staleness belongs to a separate axis. `inquiry_state` describes the inquiry's own life: open, gone stale waiting on the customer, or superseded by a revision. `bid_decision_state` says whether a human has ruled on it.

**What goes wrong if the two are mixed up?**
The contract's warning is that a quiet customer silently becomes a no-bid.

**When does a line leave the block?**
On quote, decline or withdrawal it moves to `## Closed`, with the date.